**Starting a run when something happens, not only at a set time**

Hana leads a mobile team whose pull requests arrive at all hours. Her timed Claude Code job sometimes reaches a new PR long after it was opened. She also has an internal release tool that she would like to kick off the same job.

A Claude Code cloud scheduled task, created with `/schedule` in the CLI under a claude.ai login rather than an API key, runs on a timer but can also be started by events. For activity on GitHub, Hana adds a GitHub-event trigger by asking Claude. For her release tool, she adds an API trigger at claude.ai/code/routines.

Before leaving the task running, she protects `main` with a GitHub branch rule that the task can't bypass, and she watches the first few runs of the new setup before trusting it unattended.